Gardeners send a plant-care app two kinds of requests, and Claude handles both: turning a note into a watering schedule in JSON, and explaining why leaves are yellowing. The developer wants one way to tell whether a prompt change helped.

What she needs is an eval, meaning a set of inputs, a way to run the app on each, and a way to grade each output. Grading comes in four forms, roughly cheapest first:

1. Programmatic check, done by code.
2. Pairwise blind comparison, where a judge picks between two outputs.
3. Model-graded pointwise rubric, where a second Claude call scores one output.
4. Human spot-check.

The choice is the cheapest method that genuinely measures what matters, and it turns on whether the output space is constrained or open-ended. Her schedules are constrained, so schema validation works. The explanations are open-ended and need a judge, even though that costs more.